**Not every session switches images at upgrade time**

A number of sessions that already exist in a Kubernetes deployment of self-hosted Claude Managed Agents go on using the image from the earlier release even after the new one is installed. An operator who tidies the registry once the new images are pushed could remove something that those sessions still depend on. The item to keep out of any cleanup is the old sandbox image.